**Escalation ladder: you need one classic project's ID**

A colleague asks you to tag a classic claude.ai project through the project tag endpoints (beta, header `ce-project-tags-2026-10-09`), and you don't have its ID. Work through these rungs in order.

**Rung 1: the spend export.** With a role that can view spend by project, open the spend by project or tag page under **Organization settings** (claude.ai/admin-settings/usage/projects) and use **Export CSV**. Both kinds of project appear, classic and new projects experience, provided they had spend in the period you pick, up to the last 30 days. This rung can fall short if the project had no recent spend. It can also leave you unable to recognize the project by name, because one that isn't open to your whole organization is labeled **Private project**.

**Rung 2: the Claude Enterprise Analytics API.** Confirm that the API is turned on and that you have the `read:analytics` scope. Its listings depend on activity in the period you request.

**Rung 3: the Compliance API.** List projects returns every project, with the ID in `id`. It is the source to use when nobody ever used the project, or when a classic project was deleted. The Compliance API must be turned on, and the key needs `read:compliance_user_data`. Do not add that scope to your tagging key. It grants read access to every chat, file, and project in the organization, so it belongs on a separate key.

**Rung 4: skip the API.** When the classic ID stays out of reach, ask someone who can edit the project to apply the tag directly in claude.ai.